CWE-798, CWE-259, CWE-321 and CWE-671 mark a hard-coded credential finding, whether the code appears in a finding's `cwe_id` or among its `other_cwe_ids`. For such a finding, pointing at the changed line would mean pointing at the credential. The machine-readable JSONL and SARIF files already leave that link out, and the report spec of the Claude Security plugin for Claude Code has CLAUDE-SECURITY-RESULTS.md match them by giving the finding no "Link to the change" line.